# Three Quality Getters Compared: Video, Audio and Screen Share

The Zoom Meeting SDK for Windows has one meeting service method per media type for checking connection quality. The three look alike, but each needs different meeting conditions.

| Method | With `true` | With `false` | Requirement |
|---|---|---|---|
| `GetVideoConnQuality` | Video being sent | Video being received | At least 2 users sending/receiving video |
| `GetAudioConnQuality` | Audio being sent | Audio being received | At least 2 users actively sending audio |
| `GetSharingConnQuality` | Screen share being sent | Screen share being received | At least 2 users in the session, at least one of them sharing a screen |

**What they share.** All three report on the local user and nobody else. The boolean argument picks the direction in the same way each time, so a complete picture of one medium takes two calls:

```cpp
ConnectionQuality sentQuality = meetingService->GetAudioConnQuality(true);
ConnectionQuality receivedQuality = meetingService->GetAudioConnQuality(false);
```

The return type is also common. It is the `ConnectionQuality` enum, whose seven values are declared in the order `Conn_Quality_Unknown`, `Conn_Quality_Very_Bad`, `Conn_Quality_Bad`, `Conn_Quality_Not_Good`, `Conn_Quality_Normal`, `Conn_Quality_Good`, `Conn_Quality_Excellent`.

**Where they differ.** Two users are the minimum in every case, but what those users must be doing changes. The video method wants at least two people sending or receiving video. The audio method asks for at least two who are actively sending audio. The screen share method needs only one person to be sharing, provided that the session holds two or more users.